An online bookstore queues thousands of blurb translations as a bulk job and also offers editors a live chat that uses the same long style guide. One engineer suggests slipping a no-reply item into the bulk job so that the guide is already loaded when the editors log in.

The Claude Message Batches API will not take that item. Cache pre-warming uses `max_tokens: 0` to write a prompt prefix into the prompt cache without generating output, and `max_tokens: 0` is rejected inside a batch request. Pre-warming exists to cut time-to-first-token, the wait before a reply begins, and that measure does not apply to batch processing. An entry written during a batch would also likely expire before the follow-up request runs.

For the editors' chat, the pre-warm belongs in an ordinary Messages API call with `cache_control` on the style guide, completed shortly before they arrive. The default cache lasts 5 minutes.